An office manager is happy for Claude to move quickly through most of a weekly update, but one action in a connected app makes him cautious. His workaround is typing "check with me before doing that" at the start of every conversation.

Claude has a setting for exactly that case. Connectors link apps such as Gmail or Slack to Claude, and an individual connector tool can be set to "Always ask." Claude is built to ask before each use of a tool set this way.

This is narrower than the permission setting in the message box, where Auto or Manual applies to the whole conversation. "Always ask" targets one tool. For work with real consequences, like sending messages, the manager should still stay close and review what Claude does.